**Can Claude Code run something whenever my `.env` file changes on disk?**

**Answer:** Yes, with the `FileChanged` hook event, which fires when a watched file changes on disk. You choose the files through the `matcher` field, listing filenames separated by `|`. This configuration watches `.envrc` and `.env` in the working directory and reloads variables with direnv:

```json
{
  "hooks": {
    "FileChanged": [
      {
        "matcher": ".envrc|.env",
        "hooks": [
          {
            "type": "command",
            "command": "direnv export bash > \"$CLAUDE_ENV_FILE\""
          }
        ]
      }
    ]
  }
}
```

`CLAUDE_ENV_FILE` is the script that Claude Code runs as a preamble before each Bash command. One caution on the matcher: when building the watch list, Claude Code splits the value into literal filenames and does not evaluate it as a regex.